A systems integrator for a logistics firm is scripting how its support center is divided geographically. He searches the Zoom plugin's granular OAuth scopes reference for the permission to edit one of those divisions, types the word correctly, and finds no match.

The reason is a spelling. In that reference, which the Zoom plugin for Claude carries for Zoom Contact Center endpoints, the scope (permission string) for Update a region is written "udpate", not "update". The region scopes are listed as follows:

```
List regions     contact_center:read:list_regions:admin
Get a region     contact_center:read:region:admin
Create a region  contact_center:write:region:admin
Update a region  contact_center:udpate:region:admin
Delete a region  contact_center:delete:region:admin
```

Searching for the endpoint name, Update a region, or for `udpate` brings up the row. Listing regions also has its own resource name, `list_regions`, while the other four use `region`.